A request sent a few minutes ago may be missing from the User profiles page in the Claude Console, and that is expected. The page's numbers update roughly hourly, and a given request can need a few hours before it is counted. An app owner in the Claude Platform OAuth linked billing beta therefore shouldn't watch these numbers to halt a customer at a self-chosen threshold. Stopping usage at a limit is the work of the customer's own spend caps.